# Field Guide to Infor M3 Programs Used by Claude for Manufacturing

The Claude for Manufacturing plugin reads Infor M3, an ERP (enterprise resource planning) system, through calls named for an M3 program and a transaction. This guide groups the production, purchasing, planning and clock calls by program.

**PMS100MI, production.** `PMS100MI_SearchMO` and `PMS100MI_Get` return work orders, the equivalent of NetSuite's `workorder`. `PMS100MI_LstOperations` holds standards and actuals for each operation: `SetupTime` and `RunTime`, `UsedLaborSetupTime` and `UsedLaborRunTime`, `ScrappedQuantity` and others. `PMS100MI_LstMaterials` returns a work order's materials as component items and quantities.

**PPS200MI, purchasing.** Purchase orders (`purchaseorder` in NetSuite) take two calls, `PPS200MI_SearchHead` and `PPS200MI_LstLine`. Receipts (`itemreceipt` in NetSuite) come from `PPS200MI_LstReceiptsByPO`, with the fields `ReceivingNumber`, `TransactionDate` and `ReportedQuantity`.

**CRS620MI and PPS115MI, suppliers.** `CRS620MI_SearchSupplier` and `PPS115MI_LstAltSupplier` take the place of NetSuite's `vendor` record.

**MMS080MI, usage and demand.** `MMS080MI_LstMtPlByItmWhs` supplies usage and open demand, which a NetSuite plant draws from usage history.

**ARS200MI, time.** `ARS200MI_ServerTimeZone` gives the server clock in its `UTCTime` field. The NetSuite counterpart is the account time zone.

One caution applies to receipts and equally to shipments: the lot appears in neither call's output. The plugin reads lots that are on hand and lots on work orders, and it treats any statement of what came in or shipped by lot as unverified until it is confirmed.